**Q: A colleague wants to run an AI hackathon. My hunch is that people would learn more willingly that way than from being told to adopt AI. Does Anthropic back that up?**

A: It does. Anthropic's Enterprise AI Transformation Guide recommends hackathons as a form of experiential learning and warns against overlooking it. The guide says hackathons bring energy and experimentation to what could otherwise feel like mandatory corporate training. Its description of the format is specific: teams compete to solve real business problems using AI. Under those conditions, the guide claims, learning happens organically and builds enthusiasm that top-down mandates can never achieve.